The Message Batches API offers a lower-cost route for Claude requests whose answers are not needed right away. It takes ordinary Messages API requests and processes them asynchronously, which means that the replies are collected later instead of being returned on the call that submits them. In exchange, all token usage in a batch is billed at 50% of standard prices. The wait is bounded: most batches complete within 1 hour, and the maximum is 24 hours.